**Q: Combined two sources in Data Studio. Totals doubled, some rows gone. Which skill helps?**

Use `data-studio-blend-and-join`, one of the skills in the Data Studio Skills - Automations.app plugin from the Claude marketplace. A blend is Data Studio's way of combining data from several sources, and this skill is described as diagnosing exactly the two symptoms you see: duplicate totals and missing rows. It works by matching four things across the sources in the blend. These are the grain (the level of detail one row represents), the keys that link rows together, the join type, and the filters applied to each source.